**Signature of a browser toolset URL policy**

A URL policy for Claude's beta browser toolset takes two arguments, the call's context and a URL string, and returns nothing. Python writes it as `def url_policy(context: BetaURLContext, url: str) -> None`; TypeScript as `function urlPolicy(ctx: BetaURLContext, url: string): void`. The SDK invokes it before the driver's `navigate`, passing the URL unchanged from what Claude wrote. Attach it when constructing the driver. `MyBrowser` below is your subclass of `BetaAbstractBrowserToolset20260801`, and `backend` is your object that controls the browser.

```python
browser = MyBrowser(backend, url_policy=url_policy)
```